**Q: Can a Tres Finance data collection work for some of my wallets but not others? If so, where do I look for the details?**

It can. A commit, the Tres Finance run that collects on-chain data for onboarded wallets, may succeed for some wallets and fail for others. The tres-data-collection-commit skill in the TRES Finance plugin for Claude Code calls this a partial failure. The top-level `status` and `message` fields returned by the `triggerCommit` mutation give only the summary. For deeper diagnostics, open the TRES UI and go to the Data Collection logs.